On Claude Platform on AWS, a storage destination for Enterprise Frontier Safeguards (EFS, in beta) can't be deleted after a workspace has used it. A customer-owned Amazon S3 bucket that workspaces have left therefore keeps showing as **Draining**, the status for a bucket that was used before and isn't used now. Plan to keep the bucket, together with Anthropic's access to it.